Two different folders are named `scripts` in the `code-quality` Claude Code plugin that plugin-dev's plugin-structure skill presents as its standard example in anthropics/claude-plugins-official. The one at the plugin root contains `run-linter.sh` and `generate-report.py`. The other is `hooks/scripts/`, which contains `validate-commit.sh`, the script that goes with the plugin's hook configuration. That configuration is the file `hooks/hooks.json`.